**Sorting a game bundle into signed and unsigned**

A tabletop game toolkit has Claude assemble a session pack: an SVG map, a FLAC ambience loop, an MP4 intro, a PDF rulebook, and a spreadsheet. The developer wants a "has origin data" column and must know which rows to expect filled.

On the Claude API, files Claude produces with the code execution tool carry C2PA Content Credentials (signed manifests in the metadata) when downloaded through the Files API, if the format is supported. Supported formats include PNG, JPEG, GIF, WebP, TIFF, HEIC, AVIF, SVG, MP4, MOV, MP3, WAV, FLAC, and M4A.

The map, loop, and intro therefore arrive signed. The rulebook and spreadsheet don't, because PDFs, text files, and office documents aren't supported formats for signing. Artwork that players upload is stored as-is, along with any Content Credentials it already carries.